**One severity level for two missing feeds**

A trivia-night question writer pulls two feeds from a cloud bucket: readable conversation copies and safety messages. Its developer is assigning alert severities and assumes the safety feed follows harsher failure rules.

In Enterprise Frontier Safeguards (EFS, in beta), both behave alike. Transcripts are readable copies of prompts and responses. Safety Correspondence means Safety Cases, Safety Notices, and the customer's Safety Case Responses. A write failure for Safety Correspondence has the same effect as one for Transcripts: while Anthropic can't write to that bucket, neither Transcripts nor Safety Cases arrive there. On Claude Platform and Claude Platform on AWS, a failure of this storage alone doesn't block requests, so the alert signals missing deliveries. Sealed Safety Data, the encrypted category, has a different rule: requests might be refused after a grace period of up to 24 hours.